**I added an MCP server in Claude Code and assumed my teammates would get it from the repo. They didn't. What did I miss?**

The add commands write to local scope unless you say otherwise, so nothing was shared. There are two ways to give your team an MCP (Model Context Protocol) server. The first is to include `--scope project` in the add command:

```bash
claude mcp add --scope project --transport http example https://mcp.example.com/mcp
```

The flag works with `claude mcp add-json` too. The second is to put the entry under `mcpServers` in a `.mcp.json` file at your project root and commit that file. Anyone who hasn't yet approved a project-scoped server from `.mcp.json` sees it as pending approval until they run `claude` in the project folder and approve it.